Because the eval viewer relies on exact field names, grading results for a skill's test runs have to be written with `text`, `passed` and `evidence` in the expectations array. Alternatives such as `name`, `met` and `details` are not to be used, and neither is any other variant. The requirement applies to the `grading.json` file saved in each run directory under the skill-creator skill, which Anthropic publishes in its claude-plugins-official repository on GitHub.